**After a reconnect, there's a hole in my log of Claude Managed Agents session events. Doesn't the stream resend what I missed?**

It doesn't. `GET /v1/sessions/{id}/events/stream` is the primary way to receive agent output in real time, but this SSE (server-sent events) stream has no replay. You recover missed events from the list endpoint.

Follow the same order on every connect, the first one included:

1. Open the stream with `GET /v1/sessions/{id}/events/stream`.
2. Fetch `GET /v1/sessions/{id}/events`.
3. Dedupe the two sets by event ID.
4. Only then proceed.

A gap can cost more than log lines. If the missed event was a tool call waiting on your client, the session deadlocks.